**Which values can I read back from `anthropic_federation_rule_workspace`?**

Four, and all of them are Strings: `created_at`, `created_by_actor_id`, `id` and `workspace_name`. The Anthropic Terraform provider lists these as read-only attributes of the resource, which enables a federation rule for a workspace. You don't set them in configuration; the arguments you write are the required `federation_rule_id` and `workspace_id`. In brief, `created_at` says when the workspace was enabled for the rule, `created_by_actor_id` identifies who enabled it if that is known, `id` is the workspace's tagged ID, and `workspace_name` is its display name, which is null in the enable response.